Inspecting a Lovable project, viewing its edit history, reading analytics, uploading files and using external integrations with Linear, Notion and Slack are all available from Claude Code. These capabilities belong to the full Lovable MCP toolset, exposed by Lovable's official Model Context Protocol server. A user reaches them through the Lovable plugin, which offers the toolset in addition to its three main commands (`/lovable:build`, `/lovable:iterate` and `/lovable:db`).